**Where not to put sensitive information when classifying Claude Enterprise spend**

Any member of a Claude Enterprise organization can see the categories and codes that the organization uses to classify claude.ai project spend, so choose wording that is fit for every member to read. The categories are project tag key names, for example `team`, and the codes are project tag values, for example `research`. Check each value with that audience in mind before your system adds it through the beta Admin API for project tags.